A print shop still enters orders into an old desktop program with no programming interface, and the macro that fills in its forms breaks whenever a window moves. The developer wants Claude to look at the screen and operate the program, and wants the screen captures at hand for debugging.

The computer use tool fits. It is used in the Messages API (`/v1/messages`) through the `computer` toolset or tool. It is a client-side tool, so screenshots and files are captured and stored in the shop's own environment, not by Anthropic. The debugging captures are therefore on the developer's own machines.

In the Messages API, the computer use tool is eligible for HIPAA readiness and for zero data retention (ZDR), both Legacy ZDR and the beta Enterprise Frontier Safeguards (EFS) ZDR. The browser use tool differs: it is ZDR eligible but not covered under HIPAA readiness.